To keep payloads lean, a bike-rental support chat sends a cache-troubleshooting beta header on all turns but attaches the matching request object only to a sample of them. The sampled turns come back reporting `previous_message_not_found`.

A change to cache diagnostics on the Claude API, dated September 9, 2026, explains the result. The API began storing a request's fingerprint only when the request includes the `diagnostics` object. A request with just the `cache-diagnosis-2026-04-07` header was still accepted, so nothing failed visibly, but no fingerprint was stored. A later turn that points `previous_message_id` at such a request reports `previous_message_not_found`.

The fix is to sample whole conversations rather than single turns. Include `diagnostics` on every turn, and on the first turn use:

```json
"previous_message_id": null
```

On September 23, 2026, the header itself stopped being required.